Property names inside a custom tool's `input_schema` in Claude Managed Agents (beta) must be 1–64 characters long and use letters, digits, underscores, dots, and hyphens. `input_schema` is the JSON Schema describing the tool's input. Here `order_id` is a valid property name:

```json
{
  "type": "object",
  "properties": {
    "order_id": { "type": "string", "description": "The order ID" }
  },
  "required": ["order_id"]
}
```